A checkout page at a small furniture shop sometimes fails silently, and Tomasz, the shop's only developer, wants his browsing agent to report which calls the page made to the server and how each one came back.

In the browser toolset of the Claude Messages API, the `read_network` action covers this. It returns network requests one line per entry, each with the method, URL, status, MIME type and timing. Its input, `BrowserReadNetworkInput`, has a single optional field, `tab_id`.

Tomasz has to keep the recording window in mind. The action reports only requests recorded since the driver attached to the tab and since the last read. If the checkout tab was already open before the driver attached, an empty result does not mean that the tab had no traffic, so he should not treat silence from such a tab as evidence that nothing was sent.